**Q: Zoom plugin, Linux Video SDK example: how does the bot know to stop after leaving the session?**

It uses a flag. In the session-join example of the Zoom plugin (anthropics/knowledge-work-plugins), `BotDelegate::onSessionLeave()` logs that the session was left and sets `running_` to false:

```cpp
void BotDelegate::onSessionLeave() {
    printf("[EVENT] Session left\n");
    running_ = false;
}
```

`running_` is a private `std::atomic<bool>` member of `BotDelegate`. The constructor initializes it to true, and `isRunning()` returns its value:

```cpp
bool isRunning() const { return running_; }
```

The example's main.cpp defines a GLib timeout callback, `glib_timeout_callback`, that checks `isRunning()` and quits the GLib main loop once it returns false.